A procurement tool compares bids from three suppliers in one request. Buyers need to see which bid each statement came from, and the developer has been searching every file for the quoted words to guess.

Citations in the Claude Messages API already name the origin. All three citation types, `char_location` for plain text, `page_location` for PDFs and `content_block_location` for custom content, include `document_index` and `document_title`. The index starts at 0 for the first document, so `"document_index": 1` refers to the second bid and `"document_index": 2` to the third.

The developer gives each `document` block a `title` and sets `"citations": {"enabled": true}` on it. The tool keeps its own list of bids in the order they were sent, looks up the file with `document_index`, and shows `document_title` as the label beside the claim.